**Recurring checks on work that has not been committed**

Hannah is a data analyst with a folder of scripts on her workstation. Much of what she edits stays uncommitted for days, and the scripts depend on tools installed only on that computer. She wants Claude Code to look over the work in progress on a regular timetable without being asked each time.

The option that suits her is a desktop scheduled task. Claude Code runs these tasks on her own machine, via the desktop app. That location is the reason to pick it: desktop scheduled tasks are best for jobs that need direct access to local files, local tools, or uncommitted changes, and Hannah's job needs all three.

If she later has a job that must run while her computer is off, a cloud scheduled task is the Claude Code option meant for that.